`anthropic-efs` is the program identifier that a platform uses to enroll one end customer's Amazon Bedrock project in Enterprise Frontier Safeguards (EFS), which keeps retained Claude prompts and responses in storage the customer controls. It goes in `--program-identifier` on `aws bedrock put-trusted-access-program-project-enrollment`. The project's ID goes in `--project-identifier`, and `--opt-in enabled` turns EFS on for that project.

```bash
aws bedrock put-trusted-access-program-project-enrollment \
  --program-identifier anthropic-efs \
  --project-identifier "$PROJECT_ID" \
  --opt-in enabled \
  --region us-east-1
```